**Q: 401 or 403 when a FHIR client's token has the wrong scopes?**

Use 403. Anthropic's `fhir-developer-skill`, from the Claude for Healthcare plugin in the anthropics/healthcare repository, separates the two authorization errors by whether the token itself is valid. `403 Forbidden` applies when the token is valid but its scopes are insufficient for the request. `401 Unauthorized` applies when the problem lies with the token: it is missing, expired, revoked or malformed, and the skill cites RFC 6750 for this code. A client whose token has expired therefore receives 401, while a client holding a good token without the scope that the request needs receives 403.